**What a script finds when it looks for secrets**

Imagine code in a Claude Managed Agents (beta) sandbox inspecting its surroundings for credentials. If it reads a variable backed by a vault and sees a placeholder in place of the real value, it has met an environment variable credential. A credential for an MCP server is not there to find, because that kind never comes into the sandbox and is limited by its server's URL. Both behaviors keep the vault secret outside the sandbox.